**Q: Each session container needs to authenticate to my self-hosted Claude Managed Agents server, so I just forward `ANTHROPIC_ENVIRONMENT_KEY` into it, right?**

No, leave that variable out of the container. The environment key is the worker credential that the `cma-server-admin` CLI prints when you create an environment, and the server accepts it for every session in that environment. A production container runs `ant beta:worker run` for a single session, so that key would grant it more access than the job requires.

Give the container the work item's secret instead. The server honors that secret for that one session only, which matches what the container needs. Deliver it in a file readable only by the container's user, and set `ANTHROPIC_WORK_SECRET_FILE` to that file's path.